The tokenizer, which splits text into tokens, decides how many words a context window holds. Models released before Claude Opus 4.7 fit about 750k words in 1M tokens. The current tokenizer, introduced with Claude Opus 4.7, fits roughly 555k words or 2.5M Unicode characters in 1M tokens. For Claude Haiku 4.5, the 200K-token context window comes to roughly 150k words.